# Finishing a long SSH turn with the laptop asleep

To have an SSH remote session's turn complete while Claude Desktop is closed or the device sleeps, an administrator gives the Claude Code engine a longer-lasting credential, although a permission prompt and other effects of disconnecting can still halt work. This departs from the advice to prefer short-lived tokens and carries a risk: anyone who copies the credential from the host can use it after the engine ends, until expiry or revocation at the provider or gateway. Exposure covers each host where a user has started a session and that `sshHostAllowlist` admits.